Tomás moved his podcast-summary scripts to his company's Google Cloud setup. He entered the project and workspace IDs, yet the `ant` CLI still seems to use the credential he had last month.

With Claude Models on Google Cloud (Anthropic managed), other settings can outrank the Google Cloud ones. Four kinds can take precedence: an API key, an authentication token, a configuration profile, and Anthropic's federation variables. The fix is to leave competing settings unset, such as a leftover key in his shell.

He then runs `ant auth status` and looks for `(active)` on the `Google Cloud` row. Since he supplied his IDs as flags, he has to give the status command the same flags:

```bash
unset ANTHROPIC_API_KEY
ant auth status \
  --google-cloud-project your-project-id \
  --google-cloud-workspace-id your-workspace-id
```

The two ID values are placeholders for his own.